A developer building a chess-coaching app on Claude Opus 4 turns on step-by-step reasoning and notices that the returned reasoning reads like a condensed account. Next to it sits a long, unreadable string. He wonders whether his parser is broken.

Nothing is broken. Claude Opus 4 and Claude Sonnet 4 launched on May 22, 2025 with extended thinking, the mode in which the model reasons step by step. In Claude 4 models, the default behavior of extended thinking is to return a summary of the full thinking process. The complete thinking also comes back, but encrypted, in the `signature` field of the `thinking` block.

The coaching app can display the summary to players. The `signature` value holds encrypted content and isn't text for them to read.